**Getting a credential out of ant and into another tool**

*My HTTP client has a field labeled "bearer token". I'm signed in through the `ant` CLI and want to call the Claude API from that client. What do I run to fill the field, and whose token will it be?*

Run this:

```bash
ant auth print-credentials --access-token
```

The output is an access token that other HTTP clients can send in the `Authorization` header as a bearer token. It belongs to the CLI's active profile. If you aren't sure which organization and workspace you are logged in to, check with `ant auth status` before copying anything. Access tokens expire, so run the print command again when you need a current one; it refreshes a token that is expired or near expiry before printing it.